# Troubleshooting Claude on AWS with the Anthropic Go SDK

**Symptom: two imports both want the name `aws`.**
The Anthropic Go SDK's package for Claude Platform on AWS is `github.com/anthropics/anthropic-sdk-go/v2/aws`. A file that also imports `github.com/aws/aws-sdk-go-v2/aws` ends up with a name collision. Give the Anthropic package the alias `anthropicaws`:

```go
import anthropicaws "github.com/anthropics/anthropic-sdk-go/v2/aws"
```

**Symptom: no workspace is configured for Claude Platform on AWS.**
This integration, available in beta, builds its client with `anthropicaws.NewClient(ctx, cfg)`, where `cfg` is an `anthropicaws.ClientConfig` value. Supply the workspace in one of two places: the config's `WorkspaceID` field, or the `ANTHROPIC_AWS_WORKSPACE_ID` environment variable. Check that at least one of them is set where the program runs.

**Symptom: the team uses Amazon Bedrock, but the code imports the `aws` package.**
Bedrock has a package of its own, `github.com/anthropics/anthropic-sdk-go/v2/bedrock`. The `aws` package is for Claude Platform on AWS.

**Symptom: it is unclear which Bedrock function to call.**
Find out which endpoint you are targeting.

- For `bedrock-mantle`, use `bedrock.NewMantleClient`, which streams over SSE (server-sent events).
- For `bedrock-runtime` and its `InvokeModel` API, use `bedrock.WithLoadDefaultConfig(ctx)` or `bedrock.WithConfig(cfg)`.

**Still unexplained?**
The SDK's `option` package includes `option.WithDebugLog(nil)`, a request option that might be useful during debugging.